**What runtime numbers does a hillclimb report show if I don't configure any?**

When `perf_fields` is absent from a hillclimb/v2 `state.json`, the renderer that produces `report.html` falls back to six defaults: `cost_usd`, `in_tokens`, `out_tokens`, `web_searches`, `tool_calls` and `latency_s`.

To pick your own, supply a top-level `perf_fields` array. Each entry is a `PerfField`, which describes one runtime field to surface and has the shape `{ id: string, label?: string, unit?: string }`. Only `id` is needed; `label` and `unit` are optional strings.

```json
{
  "perf_fields": [
    { "id": "cost_usd", "label": "Cost", "unit": "USD" },
    { "id": "latency_s", "label": "Latency", "unit": "s" }
  ]
}
```